**How many levels of file links should an Agent Skill have?**

One. Every reference file should be linked straight from `SKILL.md`, the Skill's main instruction file, so that Claude reads the complete file when it needs it. A flat structure looks like this:

```markdown
# SKILL.md

**Basic usage**: [instructions in SKILL.md]
**Advanced features**: See [advanced.md](advanced.md)
**API reference**: See [reference.md](reference.md)
**Examples**: See [examples.md](examples.md)
```

Here `advanced.md`, `reference.md`, and `examples.md` are each a single hop from `SKILL.md`. A file that Claude discovers only through another referenced file might get a partial read, for example a preview with `head -100`. If your Skill has such a file, add a direct link to it in `SKILL.md`.